**How to get oriented after inheriting responsibility for Claude**

A colleague has handed over "the Claude admin work" with few notes. These steps establish what you are managing and where to look.

1. **Ask how the company reaches Claude.** If it does so through a cloud platform, who can use Claude is determined by the cloud account's access controls, such as identity and access management (IAM). Access questions in that case go to whoever runs the cloud account.

2. **Name the kind of organization.** If developers build with the Claude API, look for a Claude Console organization. If people use Claude apps such as claude.ai, look for a Claude Enterprise organization. Settle this early, since the admin features that apply depend on the kind, and a company can have both.

3. **Open the matching settings.** For a Claude Console organization, go to the Claude Console at `platform.claude.com/settings/organization`. For a Claude Enterprise organization, go to Organization settings in claude.ai at `claude.ai/admin-settings`, which is also the starting point when setting one up.

4. **See what is being used.** The Claude Console has two pages for this. The Usage page at `platform.claude.com/spending/api-usage` and the Cost page at `platform.claude.com/spending/cost` show what a Claude Console organization uses and spends. For a Claude Enterprise organization, open the Analytics dashboard in claude.ai at `claude.ai/analytics`, which shows how people use Claude.

5. **Write it down.** Record each organization's kind, its settings address, and its reporting pages, so the next handover starts with those facts.